**Q: I'm brand new to the Claude API. Which endpoint do I call to get a reply from Claude, and is there a different one for back-and-forth chats?**

Use the Messages API: send a `POST` request to `/v1/messages`. The request carries a structured list of input messages, which can hold text, images or both, and the model generates the next message in the conversation.

The same endpoint covers both of your cases. For a single query, the list holds one message:

```json
[{"role": "user", "content": "Hello, Claude"}]
```

For a multi-turn conversation, you list the earlier turns in the `messages` parameter. These conversations are stateless, so each request to `/v1/messages` supplies the prior turns that the model should continue from.